A user of Claude Desktop on third-party (3P) who sees **Restricted by your admin** beside a web tool, with only **Always ask** and **Blocked** to pick, is seeing the effect of `"ask"` for that tool in `builtinToolPolicy`. A missing **Web search** or **Web fetch** row can mean that the administrator listed the tool in `disabledBuiltinTools`, although **Web fetch** survives that listing when fetches go through the organization's own MCP server. A row present on the **Plugins** page but absent from the **+** menu in one tab reflects a removal limited to that part of the app.